A travel-guide publisher sketches a two-level plan: a lead agent assigns one helper per country, and each helper launches its own background job that fans out across cities. The developer wants to build this with dynamic workflows in Claude Managed Agents (beta), the feature that lets an agent write a workflow (a program that runs many agents) and start runs of it.

That design won't work as drawn, because runs don't nest. Only the agent on the session's primary thread starts workflow runs, and an agent working in a run's thread can't start a run of its own. The publisher needs to describe the task so that the primary thread's agent starts every run, for example one run per country, or one run whose workflow covers all the cities directly.